An engineering manager wants a dollar figure for each configuration his team tested, and a junior developer has started building a spreadsheet that multiplies token counts by price lists. The manager wonders whether that step is needed at all.

For Sierra's tau2-bench it is not. The tau2-bench reference in the eval-audit-and-sweep skill, part of Anthropic's "Picking the Right Model" workshop materials, notes that each simulation in a `results.json` file already has an `agent_cost` field. That value is a dollar amount computed in advance, so the tokens do not have to be re-priced. The developer can load the file, take an entry of the `simulations` list, and read `agent_cost` directly, as the skill's own one-liner does with `s['agent_cost']`, where `s` is `d['simulations'][0]`.